**Q: As an engineer, I'd like to know how the Claude integration went for Clay's developers. Any comments from them?**

Clay software engineer Maggie Williams described integrating Claude into Clay's product suite as straightforward, according to Anthropic's case study on the sales outreach platform. She noted that Anthropic's error messaging was helpful while debugging Claude during the implementation. On model quality she said, "People love Anthropic. Claude's creative ability and speed outperform a lot of the other models we're looking at." That comparison is her assessment against the models Clay was considering at the time, and it names no specific version. Claude 3 Haiku is the model the case study features elsewhere.